**Only selected roles**, a value of the **Inspect** setting in Claude Enterprise Inference hooks, restricts inspection to members who are set to **Custom roles** and assigned a selected role. While it is set, a request that has no member behind it is not inspected by your AI security server. Requests made with API keys fall into this group, and so do Claude Tag conversations in Slack.